# Comparing four Zoom Phone scope groups

The Zoom plugin in the anthropics/knowledge-work-plugins repository lists granular OAuth scopes, which are per-endpoint permission strings, for the Zoom Phone API. The table sets four groups side by side, with base names shown before any suffix. A dash means the group has no such endpoint.

| Operation | Audio Library | Billing Account | Blocked List | Call Handling |
|---|---|---|---|---|
| Get one | `phone:read:audio` | `phone:read:billing_account` | `phone:read:blocked_list` | – |
| List-style read | `phone:read:list_audios` | `phone:read:list_billing_accounts` | `phone:read:list_blocked_lists` | `phone:read:list_call_handling_settings` |
| Update | `phone:update:audio` | – | `phone:update:blocked_list` | `phone:update:call_handling_setting` |
| Delete | `phone:delete:audio` | – | `phone:delete:blocked_list` | `phone:delete:call_handling_setting` |

Audio Library scopes in the table can be used as written or with `:admin` or `:master` added. The other three groups always carry `:admin` or `:master`.

Billing Account is read-only. Its two endpoints are "Get billing account details" and "List billing accounts", and nothing in the group creates, changes or removes an account.

Blocked List has five operations. Besides the four in the table, creating a blocked list uses `phone:write:blocked_list`. Its single-item read belongs to "Get blocked list details".

Call Handling also has a write operation: adding a call handling setting uses `phone:write:call_handling_setting`. Its only read endpoint is named "Get call handling settings", yet it maps to the list-style scope `phone:read:list_call_handling_settings`. The write, update and delete scopes in that group use the singular resource name `call_handling_setting`.